**Q: Is it right that Financial Analysis gets more pages than any other part of the memo in the ic-memo skill?**

That's correct. The ic-memo skill in Anthropic's anthropics/financial-services repository allots 2-3 pages to Financial Analysis, section IV of its investment committee memo format, which is the longest allowance. Company Overview comes next at 1-2 pages, and the other sections with a stated length get 1 page each.

Financial Analysis covers four things: historical performance in revenue, EBITDA (earnings before interest, taxes, depreciation and amortization), margins and cash flow; quality of earnings adjustments; working capital analysis; and capex (capital expenditure) requirements.